**`channelsEnabled` and `allowedChannelPlugins`**

`channelsEnabled` and `allowedChannelPlugins` are the two managed settings through which admins control Claude Code channels, the research preview MCP servers that push events into a running session. Users cannot override either one. `channelsEnabled` is the master switch: it must be `true` for any channel to deliver messages, and when it is off it blocks all channels, including those loaded with the development flag `--dangerously-load-development-channels`. `allowedChannelPlugins` determines which plugins can register once channels are enabled, replacing the Anthropic-maintained list when set.